**Can dropouts be replaced under the NIH/FDA clinical trial protocol template's sample wording?**

It depends on whether they received the study intervention. In the example text for Section 7.2 of the template in the anthropics/healthcare repository, subjects who sign the informed consent form and are randomized, but do not receive the intervention, may be replaced. The second group consists of subjects who sign consent, are randomized, receive the intervention, and later withdraw or are withdrawn or discontinued. For them the wording offers a choice of `<will>` or `<will not>` be replaced, and the protocol author selects one. The passage is example text, meant to be customized as needed.